**Adding a third answer to a Python prompt**

Yusuf writes tooling for a civil engineering office. His Python agent asks surveyors yes or no before acting, and they want a third answer meaning "yes, and stop asking about this."

In the Claude Agent SDK, the `can_use_tool` callback gets a `context` argument whose `suggestions` are ready-made `PermissionUpdate` entries. Keeping those with the `localSettings` destination and returning them as `updated_permissions` writes the rule to `.claude/settings.local.json`, so future sessions skip the prompt for matching calls.

```python
async def can_use_tool(tool_name, input_data, context):
    choice = await ask_user(f"Allow {tool_name}?", ["once", "always", "no"])

    if choice == "always":
        persist = [
            s for s in context.suggestions if s.destination == "localSettings"
        ]
        return PermissionResultAllow(
            updated_input=input_data, updated_permissions=persist
        )
    if choice == "once":
        return PermissionResultAllow(updated_input=input_data)
    return PermissionResultDeny(message="User declined")
```

Yusuf substitutes his own prompt UI for `ask_user`. He should check his installed version first, because this pattern requires `claude-agent-sdk` 0.1.80 or later.